**`subagents` and `workflows` have separate rosters**

`subagents` and `workflows`, the two sub-blocks of a `multiagent_20261001` block in Claude Managed Agents (beta), each take their own `predefined_agents` list and their own `inline_agents` setting. The lists can differ. In this Python fragment from a research lead's `multiagent` value, `worker` is a previously created, cheaper agent:

```python
"subagents": {"type": "enabled", "predefined_agents": [worker.id, {"type": "self"}],
              "inline_agents": {"type": "disabled"}},
"workflows": {"type": "enabled", "predefined_agents": [worker.id],
              "inline_agents": {"type": "disabled"}}
```

`self`, meaning a copy of the lead, is rostered for subagents only.